Members of a climbing gym can change their class bookings by chatting with Claude, which makes tool calls to the gym's MCP server. The server trusts any request that passes two tests: it comes from an Anthropic address, and its TLS handshake matches a JA4 fingerprint recorded last month.

Neither test establishes who is calling. Anthropic's outbound ranges, `160.79.104.0/21` and `153.61.208.0/20`, are shared by every Anthropic customer. A request from them proves that it came through Anthropic, not which customer sent it, so the allowlist shouldn't be the only access control on the server.

The fingerprint test should go. TLS fingerprints such as JA3 or JA4 aren't a way to identify these requests, because a software update on Anthropic's side can change the fingerprint at any time. Keep the allowlist if it's useful, and add the server's own check of the caller.